Philip Martin, Chief Information Security Officer at Uber, was asked what he would tell leaders who are hesitant about the monitoring that frontier models require. In the interview, published by Anthropic on October 13, 2026, he called AI adoption "a business imperative" that will bring real benefits to businesses and people around the world. He added that there is also real potential for harm, and that the stakes rise as models get more capable and take on more complex, autonomous work.